# Lab exercise: how much input came from the cache?

**Goal.** Use the beta Usage and Cost Analytics API to find the share of input tokens that were cache reads for one model on one day.

**Step 1: fetch the rows.** This Python SDK call spans the first week of September 2026. The one-day bucket plus the model grouping produces a row for each model and day with usage, and the largest `total_tokens` comes first.

```python
import anthropic

client = anthropic.Anthropic()

rows = client.beta.organization.analytics.usage.list(
    starting_at="2026-09-01T00:00:00Z",
    ending_at="2026-09-08T00:00:00Z",
    time_bucket_width="1d",
    group_by=["model"],
)

for row in rows:
    print(row.starting_at, row.group.model, row.usage.total_tokens)
```

**Step 2: read the metrics.** Take this `usage` object, from a sample row for `claude-sonnet-5` on September 3:

```json
{
  "uncached_input_tokens": 1284500,
  "cache_creation": {
    "ephemeral_1h_input_tokens": 0,
    "ephemeral_5m_input_tokens": 215300
  },
  "cache_read_input_tokens": 3200000,
  "output_tokens": 891000,
  "total_tokens": 5590800,
  "server_tool_use": {
    "web_search_requests": 12
  },
  "requests": 4210
}
```

**Step 3: add the input.** Input arrives in three parts: uncached (1,284,500), cache creation (0 + 215,300) and cache reads (3,200,000). Together they make 4,699,800 tokens, of which cache reads are about 68%.

**Step 4: check the sum.** Adding the 891,000 output tokens gives 5,590,800, which matches `total_tokens` in this sample. The row also counts 4,210 requests and 12 web search requests.

**Step 5: note what is missing.** No field above is an amount of money. `GET /v1/organizations/analytics/usage` reports token counts and request counts only. Dollar figures come from the second endpoint, `GET /v1/organizations/analytics/cost`, which reports cost in USD. Both endpoints cover the organization's historical data and break it down by the dimensions you choose.